A consultant has two clients, one on BigQuery and one on Snowflake, and needs to see what each database holds before documenting it. The syntax differs, and he wants a starting query for each.

The data-context-extractor skill in Anthropic's Data Analyst plugin includes sample schema exploration queries by dialect for its discovery phase:

```sql
-- BigQuery: List datasets
SELECT schema_name FROM INFORMATION_SCHEMA.SCHEMATA

-- BigQuery: List tables in a dataset
SELECT table_name FROM `project.dataset.INFORMATION_SCHEMA.TABLES`

-- Snowflake: List schemas
SHOW SCHEMAS IN DATABASE my_database

-- Snowflake: List tables
SHOW TABLES IN SCHEMA my_schema
```

On BigQuery, both steps are SELECT statements against `INFORMATION_SCHEMA`: one returns dataset names, the other the tables in a given dataset. On Snowflake, two SHOW commands do the work. He substitutes each client's real names for `project.dataset`, `my_database` and `my_schema`.